**Claude Fable 5.1: a second reason for per-message effort**

Claude Fable 5.1 follows a mid-conversation change to the top-level effort value less reliably. Its earlier replies were produced at the previous level, and it tends to remain consistent with them. On this model, then, per-message effort (a Claude API beta in which a `system` message sets the new level) has two arguments in its favor: the cached prefix still matches, and the weaker steering of a top-level change is avoided.